Universities have their own requirements in the Verification Portal application that a vendor's link opens for zero data retention or Enterprise Frontier Safeguards (beta) on Claude requests. A private university adds its accreditation ID and can skip the registration number. A public university adds an accreditation ID and a government web page that names it, and it can skip the finance figure, the majority owner, and the registration number.